SDK tracing in the Anthropic SDK connects Claude API spans to your application's OpenTelemetry traces. Set it up, then call the SDK inside one of your spans. This Python example sends a message to an existing Managed Agents session through the beta sessions methods:

```python
from opentelemetry import trace

tracer = trace.get_tracer("my-service")

with tracer.start_as_current_span("summarize_issues"):
    client.beta.sessions.events.send(
        session.id,
        events=[
            {
                "type": "user.message",
                "content": [{"type": "text", "text": "Summarize the open issues"}],
            },
        ],
    )
```

Your span holds the SDK span, and the SDK span holds the API span. Send all of them to the same observability platform so it can display one trace.